**Three tags for a latency diff**

*Measured*, *proposed* and *quality not checked* are the tags attached to latency changes in a Claude API project. *Measured* means timed and also checked on the eval, the project's quality test. *Quality not checked* means timed at most. *Proposed* marks an edit that hasn't been measured yet. Every change arrives as its own diff carrying one tag, so effects stay separable, and it is committed only on the user's word.